Anthropic can tell which tenant, which subscription, and which Foundry resource a Claude call through Microsoft Foundry went to. It gets this information from Microsoft on each call, whether the deployment is Hosted on Azure or Hosted on Anthropic. These values are the account identifiers for the customer's Azure account.